A coffee roaster named Tomás is ready to pay people to film short clips about his beans, but he is unsure how the money should be counted. Should a creator earn for every clip he accepts, for how many people watch it, or from a pool?

Hermoso Creators & Affiliates, a plugin in the Claude marketplace, supports each of these. According to its listing, a Hermoso creator campaign pays creators for posts under one of three payout models: per 1,000 verified views, per approved post, or from a pool. If Tomás cares most about reach, paying per 1,000 verified views ties the payout to viewing. If he wants to pay for each clip he signs off on, the per approved post model fits. He picks the model when the campaign is set up with the plugin's run-creator-campaign skill.